Every morning, the admin panel of an ad-copy generator shows a green check next to each agency that Anthropic hasn't restricted or banned. The product runs on Claude Platform on AWS, where each agency is an end customer with a user profile, a record whose ID attributes requests to that customer. The developer fills in the green check by reading the profile's enforcement fields.

That logic has a gap. On Claude Platform on AWS, the enforcement fields of a user profile don't always report restrictions and bans. A profile whose fields show nothing may still belong to a restricted or banned customer, so the panel shouldn't present it as cleared. Before redesigning the status column, the developer reads the guidance on managing user profiles on Claude Platform on AWS, which explains what these fields show on that platform.